Reading traffic logs from a Streamable HTTP server, a student learning the Model Context Protocol (MCP) notices small messages going from server to client during long silences. They belong to no tool call, and he asks why these alone get a pass.

Those messages are `ping` requests. SEP-2260 (created 2026-02-16, Final) gives `ping` special status because it is primarily a keep-alive and health-check mechanism. For Streamable HTTP servers, it allows SSE (server-sent events) streams to be maintained for extended periods when there are no notifications or requests to send. The proposal said that future transport implementations will remove the need for dissociated pings, meaning pings tied to no client request, and it recommended transport-level SSE keepalives for idle connections. Since SEP-2260 is a historical record, the student should read the current MCP specification for today's rules.